`opentelemetry.instrumentation.httpx` is one of three strings that locate at-risk observability code in an upgrade to `anthropic` Python SDK 1.x. `HTTPXClientInstrumentor` and Sentry's `HttpxIntegration` are the other two. Tracing and APM (application performance monitoring) instrumentation of this kind patches `httpx`, and it stops seeing SDK traffic on 1.x, whose HTTP layer is `httpx2`. No error accompanies the loss.

```bash
rg -n -F "opentelemetry.instrumentation.httpx" src/
rg -n -F "HTTPXClientInstrumentor" src/
rg -n -F "HttpxIntegration" src/
```